**Q: Does the Claude apps gateway Terraform module for AWS have a separate setting for the RDS final snapshot? I assumed it did.**

It doesn't need a separate one. In the Claude apps gateway module for ECS Fargate (`examples/gateway/aws/terraform` in anthropics/claude-code), the `deletion_protection` variable does double duty: besides blocking accidental deletion of the RDS instance and the ALB, it also controls the RDS `skip_final_snapshot` setting. As a result, a protected RDS instance always leaves a final snapshot behind. Setting `deletion_protection = false` and running `terraform apply` flips RDS to `skip_final_snapshot`, which is the path meant for tearing down a trial. The variable's default is `true`.